**`jwks` in Update Federation Issuer**

`jwks` is an optional body parameter of the Claude API's Update Federation Issuer endpoint, `POST /v1/organizations/federation_issuers/{federation_issuer_id}`. It holds the JWKS (JSON Web Key Set) configuration of a federation issuer, an external OIDC identity provider trusted by the organization. The value is a JWKSDiscovery, a JWKSExplicitURL, a JWKSInline, or null. Although the endpoint as a whole is a partial update, setting `jwks` replaces the issuer's entire JWKS configuration at once.